**We run Claude Code through Bedrock, and I was told the Monitor tool isn't available to us. Still true?**

That information is out of date. Claude Code 2.1.310 (October 23, 2026) added the Monitor tool and plugin monitors on Bedrock, Vertex and Foundry. It also added them for setups where telemetry or nonessential traffic is disabled. One restriction arrived in the same release: long foreground sleeps became blocked in those setups too. If a workflow of yours on Bedrock relied on Claude sleeping in the foreground for a long stretch, expect that sleep to be blocked from 2.1.310 on.